Weeks after building a Google Cloud bucket for Anthropic, a language-exchange app's engineer finally tests it and learns that it comes from an earlier setup template. Her Terraform folder is still intact.

For customer-owned storage in Enterprise Frontier Safeguards (beta) on Claude Platform, this message can come from the Claude Console's **Test setup** or the Admin API's activate request. The bucket is updated with the current file:

1. Add any new Anthropic accounts wherever the accounts were listed before.
2. Click **Finish setup**, enter the project's ID, and download the file over the old one in the folder.
3. Run `terraform init`, then the apply command with unchanged values.
4. Wait 10 minutes, then click **Test setup** or activate again.

Step 3 has a stop condition. If the plan fails, or would destroy or replace anything, she answers `no` and contacts the Anthropic account team.